16-bit signed little-endian PCM, a 32000 Hz sample rate and a single mono channel describe the audio that a Zoom Video SDK virtual microphone on Windows sends, and the sample rate is mandatory. Each property maps to one FFmpeg option in the Zoom plugin's "Send Raw Audio" example: the sample format to `-f s16le`, the rate to `-ar 32000`, and the channel count to `-ac 1`.

```cmd
ffmpeg -i input.mp3 -f s16le -ar 32000 -ac 1 output.pcm
```